A radio station's playlist-reporting agent uses a royalties service where an app first presents its client secret and gets a session token back. The developer assumed that hiding the client secret would hide everything that follows from it.

In Claude Managed Agents (beta), an `environment_variable` vault credential replaces a placeholder with the secret on outbound requests only. A token returned by an OAuth client-credentials grant or similar exchange arrives in the sandbox unredacted. Run the exchange in your own backend and store its result instead. In Python, with `issued_token` holding the token your backend obtained and `vault` already created:

```python
client.beta.vaults.credentials.create(
    vault_id=vault.id,
    display_name="Royalties token",
    auth={
        "type": "environment_variable",
        "secret_name": "ROYALTIES_TOKEN",
        "secret_value": issued_token,
        "networking": {"type": "limited", "allowed_hosts": ["api.example.com"]},
        "injection_location": {"header": True},
    },
)
```

The agent then sees only a placeholder. Self-hosted sandboxes don't yet support this credential type.